**Q: I read a pile of eval transcripts from our Claude app, and one block of the system prompt never seems to do anything useful. It even hurts a few cases. Safe to delete?**

Transcripts alone can't establish that. They show what a prompt block makes the model do. They don't show what the block prevents, or what it enables without any visible action. A rule that stops a bad behavior leaves little trace precisely when it works.

So when you propose removing a block as one round of eval hill-climbing (iterating on the app against a fixed eval), write down two lists: the cases you expect to recover and the cases you expect to regress. Naming only the recoveries ignores the part of the block's effect that the transcripts hide from you.